**Removing a Google Drive file without destroying it**

To remove a file through the Google Drive API v3, the google-drive-api skill's reference in claude-tag-plugins prefers sending a `PATCH` with this body, which marks the file as trashed:

```
{"trashed": true}
```

Emptying the user's trash is done with `DELETE /files/trash`. The call that the reference steers away from skips the trash altogether and removes the file permanently: `DELETE /files/{fileId}`.